When space is tight on a plant floor map, the machine's name gives way first: it is shortened, not shrunk, and the table holds it in full. The smallest text allowed is the house style's `--text-xs` size. What always remains is the state word, one of `OK`, `WATCH`, `POOR`, `DOWN`, `NO DATA`, `OEE N/A` or `UNCONFIRMED`, so that colour is never the only sign of status. These legibility rules govern the floor schematic drawn by `daily-production-report`, a skill in the Claude for Manufacturing plugin.